**Decision guide: which Claude platform charges the 1.1x US-only multiplier?**

US-only inference means that a Claude model runs solely on US-based infrastructure. What it costs, and how you ask for it, depends on where you buy Claude.

| Platform | How US-only inference is priced |
| --- | --- |
| Claude API (first-party) | 1.1x with `inference_geo: "us"` on Claude 4.6 and later |
| Claude Platform on AWS | Same as the Claude API |
| Claude Models on Google Cloud (Anthropic managed) | Same as the Claude API |
| Claude in Microsoft Foundry | 1.1x for Azure-hosted deployments of type US Data Zone Standard |
| Claude Models on Google Cloud (Google managed) | Partner-operated, own regional pricing |
| Amazon Bedrock | Partner-operated, own regional pricing |

Similar names hide different rules. Claude Platform on AWS follows Anthropic's multiplier, while Amazon Bedrock doesn't. The Anthropic managed offering on Google Cloud follows it, while the Google managed one doesn't. Foundry reaches the same 1.1x figure by another route: `inference_geo` isn't applicable there, and the deployment type triggers the multiplier.

If your decision also involves workspace geo, the setting for where data is stored at rest and where endpoint processing occurs, two of these platforms give you nothing to pick. Claude Platform on AWS doesn't let you configure it, and its Claude Managed Agents sessions effectively use `"us"`. Claude Models on Google Cloud (Anthropic managed) fixes each workspace at `"us"` and shows no **Workspace geo** field in the Claude Console.